**Our self-hosted Claude Managed Agents server isn't on Kubernetes. What are my choices for authenticating it to HashiCorp Vault, and who refreshes the token?**

With `secret_store.type: hashicorp_vault`, that leaves a token file or AppRole, and you set exactly one. `secret_store.token_file` is the path of a file containing a Vault token. Keeping that token current is the job of another process, such as Vault Agent.

AppRole needs two settings: `secret_store.approle.role_id`, the ID of the role the server logs in as, and `secret_store.approle.secret_id_file`, the path of a file holding the role's `secret_id`.

```yaml
secret_store:
  approle:
    role_id: your-role-id
    secret_id_file: /etc/cma/secret-id
```

`secret_store.approle.mount_path` defaults to `approle`. Change it if Vault mounts that login method elsewhere.